**Q: Two of our pipeline jobs publish to the same plugin, and one occasionally gets a 409 with no `error_code`. Is something wrong with the package?**

That response points to timing. On the Claude Enterprise Plugins API endpoint `POST /v1/organizations/plugins/{plugin_id}/versions`, a `409` without an `error_code` means another operation on that plugin is still in progress. It is either another upload or a change to the served version (the version members receive). With two jobs targeting one plugin, overlapping uploads fit that description.

Wait briefly and send the request again. Have your handler check for an `error_code` first, because a `409 skill_name_taken` is a different problem: a skill name conflict that you resolve by renaming the skill or removing the organization skill in claude.ai.